**Q: I assumed a Claude API response without a `container` means the sandbox was closed, so I reset my variable to `None`. Right? We also use Skills, if that matters.**

That reset is a bug. A later response may simply have no `container`, and your manual loop should hold on to the ID it already has. Overwrite the stored value only when a new `container.id` arrives, and keep sending the last one on every request. If you drop it, a resumed turn lands in a new container, and files written before the pause are gone.

Skills change the shape of the parameter. Without them you pass the ID directly as `container`; with them the ID goes inside an object next to the skills list:

```python
container={"id": <id>, "skills": [...]}
```